Claude, Anthropic's AI assistant, applies across roles, including sales, marketing, finance, HR, legal, research, and beyond. In all of them it is designed to be a collaborator, not a replacement. The best results come when the user brings their own expertise, context, and judgment to the conversation. Drafting an email, summarizing meeting notes, and analyzing a spreadsheet are simple tasks to begin with.